**AWS and Google Cloud credentials on a self-hosted worker**

The cloud credentials of a self-hosted worker, whether AWS or Google Cloud, let a script confirm its own call if the script's calls can use them. This affects Claude Managed Agents with async tools (beta, header `managed-agents-2026-04-01`), where the agent calls tools from scripts. Run tool calls in a place that has no path to those credentials and no path to the cloud metadata server.